# Lovable: Building Software Through Conversation

Lovable appears in the Claude Marketplace as an app building platform, with the label "Powered by Claude." Its listing there summarizes the product in one sentence: "Lovable empowers anyone to build, manage, and run apps or websites." The three verbs cover more than initial creation, since managing and running an app come after it has been built.

The listing classes Lovable as a software creation platform for full-stack apps and websites. A full-stack app includes both the interface that people see and the backend that works behind it. What distinguishes the method is that the building happens through conversation. A user describes what they want to make, and Lovable creates it and then iterates with that user, in the role of a technical partner.

This arrangement divides the work between the person and the platform. The person supplies a description in plain language. Lovable takes on the setup, the architecture and the code, which the listing says leaves the user free to focus on their vision for the product.

Claude has a specific place in this process. Lovable has a chat mode in which users plan their projects before creating them, and the listing says that Claude brings reasoning to that mode. It does not name a particular Claude model version. Planning in chat mode therefore comes ahead of creation: the user works out the project first, and building follows.